**`_due_system_messages()` picks the notice for each turn**

`_due_system_messages()` decides which mid-conversation system messages accompany a user turn in Anthropic's Python orchestration mode example (Claude API, `claude-opus-5-6`; the feature needs a supporting model and platform). It emits `MODE_EXIT` after the fan-out mode is switched off, `MODE_ENTER` with the complete mode text on entry, and the one-line `MODE_REFRESH` once `TURNS_BETWEEN_REFRESHERS` user turns have passed with the mode active. Sending either the entry text or a refresher sets the turn counter back to zero.

```python
due = []
if self._exit_pending:
    self._exit_pending = False
    self._mode_announced = False
    due.append({"role": "system", "content": MODE_EXIT})
if self.mode_on:
    if not self._mode_announced:
        self._mode_announced = True
        self._turns_since_reminder = 0
        due.append({"role": "system", "content": MODE_ENTER})
    elif self._turns_since_reminder >= TURNS_BETWEEN_REFRESHERS:
        self._turns_since_reminder = 0
        due.append({"role": "system", "content": MODE_REFRESH})
return due
```